Amazon Bedrock and Claude Models on Google Cloud (Google managed) are partner-operated platforms, and each has its own regional pricing for Claude. That pricing is separate from Claude API data residency pricing, where `inference_geo: "us"` costs 1.1x the standard rate on Claude 4.6 and later models. On these two partner platforms the `inference_geo` parameter is not applicable, because the endpoint URL or inference profile determines the region where inference runs.